**Q: I assumed `client.Files.Download` in the Anthropic C# SDK would hand me a `byte[]`. What does it actually return?**

It returns an `HttpResponse`, and reading the body is a separate step. The response offers two methods for that: `ReadAsStream()` gives you the content as a `Stream`, and `ReadAsString()` gives it to you as a string. The stream version looks like this, with `client` as your `AnthropicClient`:

```csharp
using var download = await client.Files.Download("file_011CNha8iCJcU1wXNR6q4V8w");
await using Stream body = await download.ReadAsStream();
```

The argument is the ID of the file in the Claude Files API. This `client.Files` call needs no beta header and requires C# SDK version 12.41.0 or later.